Each morning Devon pastes yesterday's review notes into a new prompt and then scrapes the verdict out of prose with a regular expression. Two options in the Claude Agent SDK's `ClaudeAgentOptions` replace both chores.

`output_format` asks for a reply matching a JSON schema he passes in, and the reply arrives on `ResultMessage.structured_output`. `resume` carries continuity between runs: he passes `None` on a cold run and the previous run's session id on a scheduled follow-up.

```python
options = ClaudeAgentOptions(
    output_format={"type": "json_schema", "schema": schema},
    resume=resume_session_id,  # None on a cold run
)
```

In the run summaries of the Claude Cookbook scheduled repository reviewer, which uses this Python setup, Devon will see a `StructuredOutput` entry. It is in neither `tools` nor `allowed_tools`. It comes from `output_format`, and it only carries the reply.